`.claude/hillclimb/<flow-name>/` is the default working directory for an eval hill-climbing loop, which improves a Claude-powered app over repeated runs of a fixed eval. The loop spans multiple rounds and possibly multiple sessions, so its state lives on disk there. This lets the work survive an interruption and lets the app owner see the history. The location is only a default, and the directory can go wherever fits the repo.